A ticketing site runs a Ruby web server that handles requests on many threads and also starts worker processes by forking, which means copying the running process. The developer wants to know whether one Claude connection object can be shared, or whether every call needs a mutex around it.

In the Anthropic Ruby SDK, instances of `Anthropic::Client` are threadsafe, so the threads can all use the same client. Forking has a condition: a client is fork-safe only while it has no HTTP requests in flight. The developer should therefore fork the workers at a moment when no call to the Claude API is under way.

The thread guarantee belongs to the client. The SDK's other classes, unless otherwise specified, hold no locks over their underlying data structures, so the site has to coordinate access itself if threads share such objects.